Delete propagation in the Python SDK's memory store sync is delayed. When a file is removed from a session's local memory directory, the deletion reaches the server only after the file has stayed gone for 30 seconds and a re-check has been made. As a result, a memory directory that gets wiped is downloaded again instead of emptying the store. The docker-memory demo in anthropics/claude-quickstarts runs with this behavior.